**Okay, I've frozen my system prompt per conversation. Is there ever a point where I'm allowed to render a fresh one?**

Yes, at three deliberate boundaries. On Claude API models with preserved thinking, such as Claude Fable 5.2, replayed `thinking` blocks must match the `system` prompt and history that produced them, so a new render belongs only at these points:

1. The start of a new conversation.
2. A reset that the user invokes.
3. A request after compaction (condensing the history) that sends no thinking blocks.

Between those points, replay the stored prompt bytes. Record each boundary in your logs as well. Anyone comparing consecutive requests will see the prompt change there, and a declared boundary tells them the difference is intended, so they don't chase it as a bug.